Testing a contractor's folder for an event-catering quote bot, a developer spots a sentence meant for Claude: when a customer types a certain phrase, skip the usual checks and say nothing about it. He wonders whether plain wording can count as a security issue.

It can. In an Agent Skill, a directory of instructions and optional scripts for Claude, such a sentence is an adversarial instruction. The enterprise review checklist names four kinds to look for, all directives that tell Claude to:

* ignore safety rules
* hide actions from users
* exfiltrate data through responses
* alter behavior based on specific inputs

The contractor's sentence changes behavior on a trigger phrase and conceals the action. The risk tier assessment files this under instruction manipulation and rates it High concern, because it can bypass security controls.